Nadia is building an internal admin script for a company that uses Claude Tag in Slack. Before writing any code, she wants to know which calls control where a Bundle is attached.

The Claude Tag Bundle Targets endpoints, part of the beta organization API on the Claude platform, cover this. A Bundle Target represents a Bundle's attachment to a Slack channel or Slack workspace. There are four operations, all under `/v1/organizations/claude_tag/bundles/{bundle_id}/targets`:

```
GET    .../targets               List Bundle Targets
POST   .../targets               Attach Bundle
GET    .../targets/{target_id}   Get Bundle Target
DELETE .../targets/{target_id}   Detach Bundle
```

Listing and attaching need only the `bundle_id` in the path. Reading or detaching a single attachment also takes a `target_id`. Her script can therefore show, add, check and remove a Bundle's attachments with these four calls.